**Supplying OAuth client credentials to the MCP Inspector CLI or TUI**

A static client's ID, a confidential client's secret or a CIMD metadata URL can be given directly on the MCP Inspector command line, where it beats the value in `client.json`. The flags are `--client-id <id>`, `--client-secret <secret>` and `--client-metadata-url <url>`, and no environment variable can stand in for them. The file they override, the install-level client config, lives at `~/.mcp-inspector/storage/client.json` unless you name another path. To do that in the CLI or TUI, use `--client-config <path>` or its fallback `MCP_CLIENT_CONFIG_PATH`, which the experimental `mcpdo` connection client honors too.